**Q: I maintain a plugin marketplace for Claude Code. Can an entry install one exact version of a plugin? And is there a quick way to find something in a long list of installed plugins?**

Claude Code 2.1.14, released January 20, 2026, added both.

For exact versions, it added support for pinning plugins to specific git commit SHAs. A commit SHA is the hash that identifies a single git commit, so a marketplace entry pinned this way installs exactly that version of the plugin.

For finding things, the same release added search to the installed plugins list. You type to filter the list, and the filter works by plugin name or by description.